**How asset-comps reports what is missing**

Failures and unfound information are written down, along with why they matter, in two files of the asset-comps skill from the anthropics/life-sciences GitHub repository, `enumeration.json` and `findings.json`:

```json
"anomaly_flags": ["what failed or couldn't be found, and why it matters"]
```

Research completeness is tracked separately, in `findings.json`. The number of level 1 and level 2 competitors researched is set against the total at each level, and remaining holes such as missing efficacy data are listed under `gaps`. The object holding these counts is named `coverage`.